**Avoiding shell quoting and continuing after a hook rejection**

Path placeholders in a Claude Code hook command need no quoting when the command is launched directly, with no shell involved. Release 2.1.139 made this possible through exec form, a hook field typed as `args: string[]`.

A separate need is letting Claude see why a `PostToolUse` hook rejected something and then carry on with the same turn. Claude Code 2.1.139 covered that with a config option for `PostToolUse`, which passes the rejection reason back to Claude once its value is `true`. The option is named:

```
continueOnBlock
```